**Our Console org, which sits under a parent organization, just accepted the Enterprise Frontier Safeguards terms. Did we switch on compliance logging for the whole company?**

No, the change stays with you. When a linked Claude Console organization (a workload organization beneath a Claude Enterprise parent) accepts the Enterprise Frontier Safeguards (EFS) and Enterprise Data Controls terms, the Compliance API turns on for that one organization and begins recording its activity. The parent organization is unaffected, and so are the other organizations under that parent.

One consequence to plan for: your organization can't switch the Compliance API back off by itself, since Safety Cases and Access Transparency rely on it. If you can't turn it off, the people to ask are your Anthropic account team or Anthropic support.